`roles/claude.admin` lets a person open the Console from Google Cloud. On Claude Models on Google Cloud (Anthropic managed), an applicant for Enterprise Frontier Safeguards (EFS, in beta) needs it on the Google Cloud project whose Claude organization applies. A second requirement sits beside it: the Organization Admin role in each Claude organization that the company already linked in the Verification Portal, Anthropic's site for applying to programs.